`headers` is an object of name-to-value pairs in a Claude Desktop on 3P `managedMcpServers` entry. It holds static routing and tenant headers, which the app sends only to the MCP server's own origin.

```json
"headers": {
  "X-Tenant": "example"
}
```

Credentials do not belong here. They come from the headers helper script, an executable named in `headersHelper` that prints HTTP headers as JSON.